Oleksandr is writing tests for an admin dashboard at a manufacturing company. One button takes an employee out of a group, and he wants mock failures that match what the real service can send for a rejected request with status 400.

The button calls Remove RBAC Group Member in the Claude API, `DELETE /v1/organizations/rbac_groups/{rbac_group_id}/members/{user_id}`, which only Claude Enterprise organizations can use. This endpoint has two error codes of its own with HTTP status 400: `rbac_group_grants_owner_access` and `rbac_group_owner_access_unconfirmed`. Each appears as the value of `error.details.error_code` in the response body. Oleksandr writes one mock per code, both with status 400, and has the dashboard branch on `error.details.error_code` to tell them apart. He adds a further test for the general HTTP errors, which any method of the API can also return.